**I'm new to this. Where in the Cookbook's subagent demo is the code that decides "spawn, then wait, then kill"? I can't find a workflow anywhere.**

The sequence is written in ordinary English. The async subagents example in the Claude Cookbook recipe "Async multi-agent orchestration" (June 2026, Python SDK, model `claude-opus-4-8`) gives the lead agent its plan as the first user turn passed to `run_agent`:

```python
first_user_turn=(
    "Spawn three helper agents. Instruct each to sleep a different number of seconds "
    "(1, 2, 3), report back to you 'done, slept Ns', then wait for your further "
    "instructions. After that, check that they're running, collect all three reports, "
    "then dismiss all three helpers. Finish with a one-line summary."
),
```

The lead carries out those steps by calling tools such as `create_subagents`, `get_status`, `wait_for_message` and `kill_subagents`.